At a research lab, a systems administrator prefers one short-lived process per agent job. He runs `ant beta:worker poll --on-work` with a script, so each job for the lab's self-hosted managed agent environment arrives already claimed in a fresh process. That process should finish this job, not start polling for others.

The Anthropic Python SDK's worker has `handle_item` for this case. It processes a single work item that was already claimed: it sets up the working directory and skills, runs the tools and keeps the item alive until the session is done.

```python
await client.beta.environments.work.worker(workdir="/workspace", tools=tools).handle_item()
```

Here `client` is an `AsyncAnthropic` instance, because this beta interface is async only, and `tools` is his tool list. Called with no arguments, `handle_item` reads `ANTHROPIC_WORK_ID`, `ANTHROPIC_ENVIRONMENT_ID`, `ANTHROPIC_SESSION_ID` and `ANTHROPIC_ENVIRONMENT_KEY`, all of which that `ant` command sets.